Scaling modernization past a first migration can be organized around four elements: parallel teams working on different systems, shared libraries of conversion utilities, automated testing frameworks and continuous knowledge capture. Together they form a "modernization factory." At this stage the targets grow harder, for example integrated policy calculation systems, real-time risk modeling platforms and core actuarial engines. AI agents draw on earlier work to apply proven conversion patterns again, catch common anti-patterns early and propose architectural improvements that go further than translation. Anthropic's Code Modernization Playbook places all of this from month 3 onward in its example timeline.